Background agent support came to third-party (3P) deployments of Claude Desktop in v1.19367.0 (2026-07-07). With it, long-running tasks stay signed in after the access token issued by your identity provider expires, so that token's expiry no longer signs such a task out.